**Claude Data: the product and its general availability release**

Claude Data is the name that Anthropic gave to Claude Dashboards when the product became generally available. The Claude changelog explained the change of name by scope: the product covers more than dashboards. Claude Dashboards and Claude Data therefore refer to one product, before and after its general availability release. The changelog filed the announcement under Claude's Artifacts feature and the data science department.

Six additions came with the release: data stories, certified queries, live sharing, design systems, caching, and tracked changes. Two of the six, certified queries and live sharing, were released in beta.

Data stories are one example of output that goes beyond a dashboard. Working from a user's metrics, Claude can help draft a data story, and it can also help draft a narrated video. Both are drafts, meant for the user to review before sharing them with anyone else.

Access to Claude Data depends on two conditions. The first is the plan: the product is offered on all paid Claude plans, and it can be used on web, desktop, and mobile. The second is a data connector, which links Claude to a system that holds the data. Anthropic gives a warehouse and a CRM as examples of such a connector, and Claude Data needs one in order to work.